The suggested success criteria for legal summarization with Claude number six: factual correctness, legal precision, conciseness, consistency, readability, and bias and fairness. Bias and fairness is counted as a single criterion. They are options to consider when assessing how well Claude summarizes legal documents, and they give structure to an evaluation that often lacks objective metrics and can vary from reader to reader.